A file check is an Inference hooks feature for uploads on claude.ai. When a member of an organization uploads a covered file, the check sends details about it to the organization's AI security server. That server can allow or deny the upload, and it makes the decision before the file is stored or reaches Claude. File checks are in beta for Claude Enterprise organizations.